A café owner who has never picked a report format wonders what her cash forecast will look like beyond the chat reply.

The cash-flow-snapshot skill in Anthropic's small-business plugin tells Claude to check `Output preference` in the owner's `## Business context` block and never to default to a markdown file. The default is a visual artifact, an HTML page in the house style, and the "best for skill" preference uses it too, because a forecast is read at a glance and re-run often. The 30/60/90-day nets appear as stat tiles with the confidence range as each tile's context line. Transactions sit in a table with right-aligned amounts, and a small header panel holds the sources and opening balance. Each risk flag carries a status pill: critical for a projected shortfall, warn for late-payer and thin-data flags.